After a good year, a software engineer holds some stock and some crypto that he intends to give away. He has not yet chosen which causes to support, and he wonders whether he can set the assets aside now and pick recipients later.

The Claude marketplace listing for the Daffy MCP plugin describes a service built around that order of steps. According to the listing, Daffy is a donor-advised fund: one account for all of a person's giving. Members add cash, stock or crypto, and they get their tax deduction when they contribute. They can invest the fund to grow tax-free. They then give to any of 1.5 million+ US charities whenever they are ready. By Daffy's description, the engineer's deduction comes at the time of his contribution, while the choice of charity can wait.